`endpoint_changes` is an optional array on the `claude_desktop_deployment_configuration_updated` activity in Anthropic's Compliance API (`GET /v1/compliance/activities`). It lists the endpoint settings of the Claude Desktop deployment configuration whose value the update added, changed or removed. Endpoint settings are the inference endpoint, identity provider endpoints, the telemetry collector, managed MCP servers, and banner links, both organization-wide and per group. Every entry has three strings: `setting`, `previous_host` and `host`. For the configuration's first version, the array contains every endpoint setting that the configuration states.